**Can tool executions be traced along with Claude requests?**

Yes, when the tool runner is what executes them. A developer who wants to see both the calls sent to Claude and the tools run between those calls can get a separate record, called a span, for each one. A request sent by the SDK yields one span, and a tool use run by the tool runner yields another. These per-request and per-tool-use spans come from OpenTelemetry tracing in the Anthropic SDK.